A Claude API request without `billing_policy` in its body doesn't need the beta header for customer billing. Once `billing_policy` (the field that chooses between the developer and a linked customer as payer) is present, the request must also carry the beta header value `user-profiles-billing-2026-10-01`. That value identifies Linked billing, which is prerelease software under the Claude Platform OAuth Beta Service. Production suitability isn't assured, and the behavior, parameters, and endpoints may all change during the beta.